**No output after setting a variable for Claude Code**

Silence after an `export`, `$env:` or `set` line is normal: when you assign an environment variable for Claude Code and it succeeds, the shell displays nothing. To see whether the value took hold, print it back without switching shells. With `API_TIMEOUT_MS` as the example, CMD users type `echo %API_TIMEOUT_MS%`, PowerShell users type `echo $env:API_TIMEOUT_MS`, and on macOS, Linux or WSL the command is `echo $API_TIMEOUT_MS`.